**Q: Is pypdfium2 a reasonable swap for PyMuPDF? I saw it mentioned in the PDF skill of Anthropic's research agent demo and assumed that's the role it plays.**

Yes, that matches how the skill presents it. The pdf skill's advanced reference (`research-agent/.claude/skills/pdf/REFERENCE.md` in anthropics/claude-agent-sdk-demos) says that pypdfium2 serves as a PyMuPDF replacement. It describes the library as a Python binding for PDFium, which is Chromium's PDF library, and calls it excellent for fast PDF rendering and image generation. The license is listed as Apache/BSD. The reference's pypdfium2 examples render pages to PNG and JPEG images and extract the text of each page.